To give a workload such as a CI deployment bot its own named identity in a Claude API organization, an administrator creates a service account. The operation that does this is Create Service Account, called by sending a `POST` request to `https://api.anthropic.com/v1/organizations/service_accounts` (path `/v1/organizations/service_accounts`). The new account belongs to the caller's organization. Authentication uses an `org:admin`-scoped OAuth access token, since the endpoint refuses Admin API keys.